A firm's founder wants to put a customer's kind words and a magazine award badge on a landing page and asks what text belongs beside each. The SEC compliance checklist in Anthropic's Claude for Financial Advisors plugin (July 2026 snapshot) supplies two templates, to be adapted to the firm's approved language:

```
This testimonial was provided by a current client [/ non-client]. [No] compensation was provided. [Material conflicts: ...]

[Rating] awarded [date] for [period] by [provider]. [Compensation [was/was not] paid to receive or promote the rating.]
```

The testimonial text says whether the speaker is a current client or a non-client, whether compensation was provided, and what material conflicts exist. The third-party rating text gives the rating, its award date, the period covered, the provider, and whether compensation was paid to receive or promote it.